**Q: Claude Code says my MCP server is "blocked by enterprise managed policy", so that has to be IT's doing, right? I was about to file a ticket.**

Hold the ticket until you've checked your own files. Despite its wording, `MCP server <name> is blocked by enterprise managed policy` can come from your own settings, such as a matching `deniedMcpServers` entry in `~/.claude/settings.json` or in the project's `.claude/settings.json`.

Open your user and project settings files and look for `deniedMcpServers`, `allowedMcpServers`, `strictPluginOnlyCustomization` and `disableClaudeAiConnectors`. If one of them blocks the server, change or remove it. When none of your own settings explains the block, ask your administrator which managed setting blocks the server.